While tidying his Linux workstation, a research assistant named Kwame finds a small file with an odd name in `~/.config/Claude-3p/`. He never created it and wonders whether it records who he is.

The file is `ant-did`, written by Claude Desktop on third-party (3P). When the app first launches in 3P mode, it generates a random identifier for the device and OS user account and saves it to `ant-did` in the application-data directory, which on Linux is the folder Kwame opened.

The identifier is random and holds no name or email address. It can still become connected to a person: if someone signs in to Claude or Claude Console from the app, Anthropic can link the identifier to that account or its organization.